On a whiteboard, a vinyl-record reseller's developer sketches an agent with three jobs: clean up the stock file, open a pressing's discography page by its link, and look up recent listings online. The shop's account is on Amazon Bedrock, so she checks each job against what that platform offers.

Amazon Bedrock offers Claude Managed Agents in beta for all models, so model choice is no obstacle. The limitation concerns two of the built-in tools. Web fetch (`web_fetch`), which fetches content from a URL, and web search (`web_search`), which searches the web, are not available on Amazon Bedrock.

The stock cleanup needs only tools such as `read`, `edit` and `bash`, which the limitation does not name. The other two jobs cannot use the built-in web tools. For the listings lookup, an agent can use AWS's Web Search Tool through Amazon Bedrock AgentCore Gateway.